**Q: I just revoked the old key as the last part of rotating the key on our Claude Code self-hosted Agent Proxy. What's the final check? We have one on a VM and some in pods.**

On the proxy's machine, query the readiness endpoint and confirm that it settles on `200`:

```bash
curl -s -o /dev/null -w '%{http_code}\n' http://127.0.0.1:8081/readyz
```

On a VM, `/readyz` can answer 503 briefly while the proxy switches to the new Agent Proxy key, so repeat the request if you see that.

For Kubernetes pods that use `/readyz` as their readiness probe, you can list the pods instead of running `curl`. Do that two minutes after you revoke the old key, and check that each pod is ready.